**Annotated script: a Python cost estimator for Claude Fable 5.2**

The functions below make no API calls. They turn token counts into dollars using Claude Fable 5.2's prices per million tokens (MTok).

```python
FABLE_5_2 = {            # USD per million tokens
    "input": 8.00,
    "output": 40.00,
    "cache_write_5m": 10.00,
    "cache_write_1h": 16.00,
    "cache_read": 0.20,
}

def cost(tokens):
    return sum(FABLE_5_2[k] * n / 1_000_000 for k, n in tokens.items())

def batch_cost(input_tokens, output_tokens):
    return 0.5 * cost({"input": input_tokens, "output": output_tokens})

print(cost({"cache_write_1h": 500_000, "cache_read": 10_000_000,
            "input": 250_000, "output": 100_000}))   # 16.0
print(batch_cost(1_000_000, 1_000_000))              # 24.0
```

**The price table.** Claude Fable 5.2 has five token prices: $8 for input, $40 for output, $10 for a 5-minute prompt cache write, $16 for a 1-hour write, and $0.20 for a cache read. The first example adds $8 of writes, $2 of reads, $2 of input, and $4 of output.

**The batch function.** Requests sent through the Batch API are 50% off, and for Claude Fable 5.2 the discount applies to input and output. One million tokens of each drops from $48 to $24. This function covers uncached input and output only.

**Extending the script.** Give every added model its own cache read value, because the percentage of base input price varies:

- 2.5% on Claude Fable 5.2, Claude Mythos 5.2, Claude Fable 5.1, and Claude Mythos 5.1
- 5% on Claude Opus 5.6, Claude Opus 5.5, Claude Sonnet 5.6, and Claude Sonnet 5.5
- 10% as the standard rate elsewhere

Claude Sonnet 5.6, with a $2 input price, works out to $0.10 per MTok read. A hard-coded 10% would price Claude Fable 5.2 reads at $0.80 when the real figure is $0.20.